**Renaming secrets in a ski resort's Java tool**

A ski resort's Java setup routine runs inside a `limited` cloud sandbox on Claude Managed Agents (beta, header `managed-agents-2026-04-01`). It creates a vault, stores a lift-sensor token and renames a few credentials for the new season. The developer expects the renames, at least, to be safe.

All of these calls are due to return 403. The rule covers creating or updating a vault, creating a `static_bearer` or `environment_variable` credential, and updating its `auth` (`Auth` in C# and Go). It also covers an edit that touches only `metadata` or `display_name`, which is `displayName` in Java and PHP and `DisplayName` in C# and Go.

With another organization's key, the error rolls out in stages from December 14, 2026; with the session's organization's key, it starts at a later date. The whole routine should leave the sandbox either way.